To equip Claude for a specialized task, a developer can supply instructions, scripts, and resources arranged in a folder that Claude loads dynamically. This only works with the code execution tool turned on. Anthropic calls these folders Agent Skills and introduced them on October 16, 2025, under the beta identifier `skills-2025-10-02`.